**Keeping hook time out of the Agent SDK startup limit**

Up to 10 minutes of hook time that Claude Code reports can be excluded from the initialization limit in an Agent SDK application that calls `startup()`. That exclusion is obtained by not setting `initializeTimeoutMs`. An application that does set `initializeTimeoutMs` needs a value large enough for the entire start. Either approach addresses the subprocess initialization timeout. TypeScript Agent SDK releases older than v0.3.304 counted all hook time toward the limit.